**Assigning a user to a PagerDuty schedule for a set window**

Putting a particular user on a PagerDuty schedule between two times is done with an override, whose body names the window and the user by reference:

```
{"overrides":[{"start","end","user":{"id","type":"user_reference"}}]}
```

That body is posted to `/schedules/{id}/overrides`. Listing overrides uses GET on the same path, and the time range cannot be skipped: both `since` and `until` must be supplied, while `editable` and `overflow` are further parameters. Taking one back out means calling `DELETE /schedules/{id}/overrides/{oid}`. Anthropic's pagerduty-api skill, in the claude-tag-plugins repository, documents these calls.